An advisor tool setup that names Claude Opus 4.8, Claude Opus 4.7 or Claude Sonnet 5 as the advisor is rejected when the request runs on Claude Sonnet 5.5. Code ported from Claude Sonnet 5 needs other checks too. Forcing a tool with `tool_choice` now yields a 400, as does disabling thinking with the type `disabled`. Thinking blocks belong to one model and one conversation. On Google Cloud and the Claude API, computer use with Claude Sonnet 5.5 calls for `computer_toolset_20260801`.